**Q: I'm building a little activity log in Ruby that shows which tools my Claude Managed Agents session uses, MCP ones included. It'd be nice to flag calls that are held up waiting for me, too. What should I look at?**

A: Match two event types on the beta session stream, `:"agent.tool_use"` and `:"agent.mcp_tool_use"`. Both give the tool's name as `event.name`. A call is paused for your decision when `event.evaluated_permission == :ask`.

```ruby
client.beta.sessions.events.stream_events(session.id).each do |event|
  case event.type
  in :"agent.tool_use" | :"agent.mcp_tool_use"
    puts "[Using tool: #{event.name}]"
    puts "waiting for a decision" if event.evaluated_permission == :ask
  else
    # ignore other event types
  end
end
```

You'll see `:ask` under the `always_ask` permission policy, and also under `auto` when no determination was made. Answer those calls with a `user.tool_confirmation` event.